The `onboarding` skill in Claude for Manufacturing has a rule that setup never blocks. In line with it, three time-configuration gaps are deferrable: an untested offset (declared timezones not yet checked against an event shared by two systems), a missing planned-production-time definition (the denominator of OEE availability), and a second site's shift pattern. All three go on the gaps list, and the skills affected by each one are named there.